Push-based integration of a Claude ticket router is the more web-scalable of the two available designs. In this design, the support ticket system sends a webhook event to a routing service, which classifies the ticket's intent with Claude and routes it. The alternative, pull-based integration, has your code fetch the latest tickets on a schedule, and it is less web-scalable by comparison.